**What does the Claude Academy course about context cover? I'm trying to decide whether it's worth my afternoon.**

The Claude Academy course on giving Claude the right context teaches three connected skills. First, you learn to give Claude the right files and search results. Second, you learn to know what that material costs in tokens, the unit in which space in the context window is counted. Third, you learn to fit it all inside the context window, where everything you send to Claude has to go.

These skills matter because documents and search results land in that window, and a long PDF takes up many tokens there. The lessons use the Messages API, and the code is Python, which you only need to be able to read.